A `denyRead` pattern ending in `/**` in Anthropic Sandbox Runtime (srt) turns each non-empty directory it matches on Linux into one tmpfs (temporary filesystem) mount, just as listing the directory literally in `denyRead` does. Inside the sandbox it is an empty, writable directory. A command writing into a read-denied `build/` still writes, but loses that output when it exits. Files added on the host afterwards are hidden as well. A matched directory that is empty when the command is wrapped gets no mount, while a matched symlink to a directory always gets one, on the directory it leads to.